Opening or downloading an organization's data export file through its signed URL leaves a record in the Claude Compliance API activity feed, typed `org_data_export_accessed`. The export's other stages have their own records: `org_data_export_started` when it begins and `org_data_export_completed` when it finishes. Edits to the organization's settings for inference data residency are tracked in the same feed under `org_data_residency_updated`.